After a university IT group started sending Amazon Bedrock sign-in settings from a bootstrap server (a server that delivers configuration to the app), staff reported that Claude Desktop waits for their approval before the new values take effect.

That is how consent-required keys work in Claude Desktop on 3P, the third-party inference deployment. `inferenceBedrockBaseUrl`, `inferenceBedrockSsoStartUrl`, `inferenceBedrockSsoRegion` and `inferenceBedrockSsoAccountId` are among them. When a bootstrap server delivers one of these values, it applies only after the user approves it, unless machine-scoped device management set that server's address. The `trustBootstrapDelivery` key overrides that default.

The group can avoid the approval step by setting the bootstrap server's address through machine-scoped device management. It can also move the keys to an MDM profile, the local configuration file or the Enterprise Admin Console, because a value set in any of those three places needs no approval.